**Q: I'd like my Managed Agent to use GitHub's MCP server. In Ruby, is listing the URL enough, or is there a second piece?**

There are two pieces, and both go on `client.beta.agents.create`. Declare the server in `mcp_servers`, then add an `mcp_toolset` entry to `tools` that refers to it by name:

```ruby
agent = client.beta.agents.create(
  name: "GitHub Assistant",
  model: :"claude-opus-5-6",
  mcp_servers: [
    {type: "url", name: "github", url: "https://api.githubcopilot.com/mcp/"}
  ],
  tools: [
    {type: "mcp_toolset", mcp_server_name: "github"}
  ]
)
```

The link between them is the string `"github"`: `mcp_server_name` in the toolset matches `name` in the server declaration. The declaration holds a type, a name and a URL, with no authentication. Credentials for the server belong in a vault, which a session attaches through `vault_ids`.